To find out whether an eval covers each set of agents that run together in production, there is a script that lists those chains with their covering tasks and fails if any chain has no task:

```text
scripts/chain_coverage.py <traces> <flow dir> baseline
```

To see which subagents carry the traffic and which always appear together, there is another:

```text
scripts/coupling_map.py traces.jsonl
```

Both need only Python 3, with nothing else to install, and accept `--help` for details. They sit in the folder of the `single-agent-loop` skill in Anthropic's single-agent-loop-kit repository.